One tool, `search_flights`, is all that appears under the Tools heading of a travel listing in the Claude marketplace whose description covers flights, hotels and flight + hotel packages across global airlines and hotel suppliers. The listing that names this tool is lastminute.com, published at claude.com/marketplace/plugins/lastminute-com, where users can add it to Claude.